**Q: Do I have to bother our Primary Owner every time someone's seat type needs changing in Claude Enterprise? She's busy and I'm only an Admin.**

No, you can do it yourself. On Claude Enterprise plans, anyone with the Admin role or higher can reassign a member's seat type, and the place to do that is Organization settings > Members.

Keep in mind that reassigning seat types and buying seats are separate permissions. Changing what an existing member is assigned is open to Admins and above. Purchasing additional seats is limited to Owners, Primary Owners, and members whose custom role has Billing set to "Can manage."